**Skills, Add, upload: the individual route in Claude.ai**

Opening skills in Claude, selecting Add, choosing the upload option and picking a zip file is the path an individual Claude.ai user follows to get the Prior Auth Review sample skill. The file to pick is the prior-auth-review-skill ZIP, after the user has reviewed and adjusted it. Organization Owners on Team and Enterprise plans follow a different route, through their organization's skills and plugins.